**Briefing for workspace owners: cost and limits of the Managed Agents MCP server**

*What it is.* The anthropics/claude-quickstarts repository includes `managed-agents/mcp-server-typescript`, an MCP server that lets people operate a workspace's existing Claude Managed Agents from Claude Desktop, Claude Code or claude.ai.

*Who pays.* All usage is charged to the Anthropic credentials placed in the server config. The person chatting is not billed on their own account. The quickstart describes this as the point of the design: non-technical users can work without keys.

*How to contain spend.* The quickstart names two levers. Workspace limits should be sized with this billing arrangement in mind, and a session budget can be set at the agent level.

*What chat users cannot do to agents.* They cannot archive one through the server. `agents.archive` is withheld because it is permanent, has no undo, and a single bad tool call would brick a production agent. They also cannot author agents, since `agents.create` and `agents.update` are withheld on the view that such work belongs in the `ant` CLI or the Console and not in a chat turn.

*What else is withheld.*
- `sessions.delete` and `environments.*` are omitted as destructive infrastructure operations.
- `vaults.*` and `credentials.*` are omitted because they deal in secrets.
- `sessions.resources.add` is omitted because it requires tokens or file IDs that the chat user won't have.